Adaptive thinking is the mode that the Claude API has in mind when an error about thinking being off says "enable thinking." A request can select it in either of two ways. It can name the type:

```json
"thinking": {"type": "adaptive"}
```

It can also carry no `thinking` field at all. The phrase appears, for instance, in the 400 `invalid_request_error` for `xhigh` or `max` effort with thinking off on Claude Opus 5, Claude Sonnet 5.5 or Claude Haiku 5.5.